Samir is planning his team's January and remembers an old set of vulnerability findings for a billing service that never showed up after his scanning tool was updated. He figures he can ask about it sometime in the spring.

Spring is too late. The findings sit in the earlier version of Claude Security, the scanner in beta for Claude Enterprise plans, which was retired on November 23, 2026. Starting January 21, 2027, Anthropic will delete the projects, findings and scan history stored in that earlier version. Backups and scan session records may be kept longer, and projects already in the new experience aren't affected.

The date that matters for Samir comes sooner: anyone who still needs findings from a project that wasn't moved must contact their account team or Support by January 12, 2027. He can't export them himself, since the earlier version no longer opens.